**Q: Zoom Virtual Agent on the web, lowest friction for users: campaign embed over entry ID?**

Yes, under that condition. The `virtual-agent/web` skill in the partner-built Zoom plugin, found in Anthropic's knowledge-work-plugins repository, covers two ways to launch chat with the Zoom Virtual Agent web SDK: a campaign embed and an entry ID. One of its hard guardrails reads: "Prefer campaign embed over entry ID when minimizing user friction is a priority."

The preference is tied to that priority, so the skill does not state it as a rule for every embed. Entry ID launch remains within the skill's scope, and the skill links to an examples page on campaign and entry patterns, `examples/campaign-and-entry-patterns.md`.